**Inspecting an upload that is stored but not served**

On a pinned plugin, uploads pile up without reaching members, and a security team may want them covered too. The plugin object will not reveal their risk, since its `reach` and `content_scan` fields report on the served version. The cue in the Plugins API (Claude Enterprise) is that `latest_version_id` and `served_version_id` disagree. List the versions, apply the same flagging tests, and fetch any match by its own ID:

```
GET /v1/organizations/plugins/{plugin_id}/versions
GET /v1/organizations/plugins/{plugin_id}/versions/{version}/content
```